**Q: We've set up label blocking for Microsoft 365 in Claude Desktop. What happens if someone downloads a labeled spreadsheet and uploads it into a conversation themselves?**

The label list won't block it. The `sensitivityLabels` list belongs to the local Microsoft 365 connector's entry in `managedMcpServers`, and it is that connector that checks a file or email for a listed Microsoft Purview label. Content that reaches Claude by another route is outside the list's coverage. Three such routes exist: files that users upload, folders on the device, and other connectors. The same spreadsheet that the connector refuses to read from SharePoint or OneDrive isn't blocked by the list when a user uploads it or when it sits in a folder on the device.